**Q: Why does a skill about reviews and reputation care about my Shopify orders?**

Anthropic's review-reputation skill, part of the Small Business plugin, reads Shopify order patterns as an early form of sentiment. Its churn guidance holds that "Behavior leads reviews by weeks." On that view, trouble appears in the order data, for example as slower fulfillment or repeated refunds on one product, well before a customer writes about it. The skill argues that reading behavior early is the only chance to fix something before it becomes public. Once a review is posted the problem is already visible, so the skill has Claude surface order patterns during the weeks when the owner can still act first.